**Q: My understanding is that an archived memory store is completely frozen, so I can't even clean out what's inside. Is that how it works for stores managed with `anthropic_beta_memory_store`?**

Not completely. For a memory store (a container for agent memories) managed with the Anthropic Terraform provider's `anthropic_beta_memory_store` resource, archiving blocks some operations and leaves others open.

After archiving, the store can't be attached to new sessions, you can't create or update its memories, and you can't update the store itself. Cleanup remains possible: you can still read and delete its memories, redact their versions, and delete the store. Archiving itself can't be undone.